**Q: We use a Claude Console account, and three new developers need Claude Code. I was about to generate an API key for each of them in the Claude Code workspace. Is that the right process?**

No. Do not try to manually create API keys in the Claude Code workspace. The process is simpler: add each developer directly to your Console organization with either the Claude Code User role or the Developer role. On the admin side, that is all that's needed.

Each developer then runs this command from within Claude Code:

```
/login
```

At the login step, they select the intended Console account, which in this case is your organization's.